Test results, exception reports and support threads are examples of real project data that Claude may need to reach while working on a legacy codebase. Where that kind of data access is key, the advice from Brendan MacLean, principal developer of the Skyline protein analysis software at the MacCoss Lab, is to connect Claude to the data by building MCP integrations.